The Claude Security GitHub Action shows two symptoms that call for no action. One is this warning, which each scan shows:

```
The session changed files that later steps trust, so they were restored: .git/config
```

The other is a short run after an edit to a pull request's title or description. Nothing needs doing if the run's summary links a review, because the run repeats that verdict.